**Promptfoo says "python: command not found", but I do have python3.11 installed. How do I fix it?**

Promptfoo runs `python` in your shell by default, and you get the "python: command not found" error when no python binary is present. The README for the summarization evaluation in Anthropic's claude-cookbooks repository gives the fix: override the Python binary with the `PROMPTFOO_PYTHON` environment variable. Its value can be a path, such as `/path/to/python3.11`, or just an executable in your PATH, such as `python3.11`:

```
export PROMPTFOO_PYTHON=python3.11
```

If you keep the default, make sure that `python` points to the appropriate executable.